**`redact` on memory versions**

`memory_stores.memory_versions.redact` is one of only three methods on memory versions in Claude Managed Agents (beta); the others are `list` and `retrieve`. Versions have neither delete nor archive. Individual memories in a memory store have a wider set of five methods, including `delete` but not `archive`.

```
client.beta.memory_stores.memory_versions.list / retrieve / redact
client.beta.memory_stores.memories.create / retrieve / update / list / delete
```

These are the Python and TypeScript names. Go has `MemoryStores.MemoryVersions.List` / `Get` / `Redact` and `MemoryStores.Memories.*`.